**`order` travels inside the cursor**

`order` sets the sort direction of `GET /v1/sessions` in Claude Managed Agents (beta). It accepts `asc` or `desc`, sorts by creation time, and defaults to `desc`, which puts the newest sessions first. Each `page` cursor, the opaque token used to move between pages, encodes the `order` of the request that produced it. A cursor therefore works only with its original direction, and pairing it with a different `order` returns a 400 error.